`mcpTools`, `mcpMessages`, `mcpResourceToContent` and `mcpResourceToFile` are the Model Context Protocol (MCP) helpers in the Anthropic TypeScript SDK. They convert MCP types to Claude API types, which reduces boilerplate when an application works with the tools, prompts and resources of an MCP server. All four are imported from one beta module:

```typescript
import {
  mcpTools,
  mcpMessages,
  mcpResourceToContent,
  mcpResourceToFile
} from "@anthropic-ai/sdk/helpers/beta/mcp";
```